**Which Google Cloud APIs to enable, and where**

Five Google Cloud APIs are enabled before model access is requested: Agent Platform, Security Token Service, Service Account Credentials, Resource Manager, and IAM. Both the enabling and the access request happen in one project that is dedicated to Claude Code. This is the first part of the cloud-side trust setup for running Claude Code GitHub Actions through Google Cloud's Agent Platform, the provider selected with `use_vertex: "true"`, and the rest of that trust setup is built in the same project.